# From Image Build to Meeting End: A Timeline of the meetingSDKDemo App

This timeline arranges templates from the Meeting SDK Linux reference in the partner-built Zoom plugin (anthropics/knowledge-work-plugins) by the stage at which each one matters.

**Stage 1: settings are written.** A `config.txt` file holds `key: "value"` lines. It identifies the meeting with `meeting_number` and `meeting_password`, carries a JWT (JSON Web Token) in `token`, and has `recording_token` and `onBehalfOf_Token` keys. Four switches, `GetVideoRawData`, `GetAudioRawData`, `SendVideoRawData` and `SendAudioRawData`, take quoted strings such as "true" or "false".

**Stage 2: the image is prepared.** The Ubuntu Dockerfile begins at `ubuntu:22.04`, with `DEBIAN_FRONTEND=noninteractive` set so that no interactive prompts appear. It installs build-essential, cmake, the X11/XCB libraries, libdbus, libglib, libgbm, libgl and libdrm packages, curl and OpenSSL packages, pkg-config, `pulseaudio` and `pulseaudio-utils`.

**Stage 3: the code is compiled and launched.** Project files are copied into `/app`.

```dockerfile
RUN cd demo && cmake -B build && cd build && make
CMD ["./demo/bin/meetingSDKDemo"]
```

**Stage 4: authentication returns.** `AuthServiceEventListener`, an implementation of `IAuthServiceEvent` from `auth_service_interface.h`, receives `onAuthenticationReturn(AuthResult ret)`. It calls its completion callback when `ret == AUTHRET_SUCCESS`. Its login, logout and identity-expiry overrides are empty.

**Stage 5: the meeting status changes.** `MeetingServiceEventListener` implements `IMeetingServiceEvent` from `meeting_service_interface.h`:

```cpp
void onMeetingStatusChanged(MeetingStatus status, int iResult) override {
    if (status == MEETING_STATUS_CONNECTING) {
        if (onMeetingJoined) onMeetingJoined();
    }
    else if (status == MEETING_STATUS_INMEETING) {
        if (onInMeetingCallback) onInMeetingCallback();
    }
    else if (status == MEETING_STATUS_ENDED) {
        if (onMeetingEnded) onMeetingEnded();
    }
}
```

The callback named for joining runs at the connecting status, and a separate callback handles the in-meeting status.